To fetch a Managed Agents agent on Amazon Bedrock from a terminal, first set `AWS_REGION`, `AGENT_ID`, `AWS_ACCESS_KEY_ID`, `AWS_SECRET_ACCESS_KEY` and `AWS_SESSION_TOKEN` in your shell. Then run this curl command:

```bash
curl https://bedrock.$AWS_REGION.amazonaws.com/anthropic/v1/agents/$AGENT_ID \
    -H 'anthropic-version: 2026-10-21' \
    -H 'anthropic-beta: managed-agents-2026-04-01' \
    --aws-sigv4 "aws:amz:$AWS_REGION:bedrock" \
    --user "$AWS_ACCESS_KEY_ID:$AWS_SECRET_ACCESS_KEY" \
    -H "x-amz-security-token: $AWS_SESSION_TOKEN"
```

No `version` query parameter is present, so the agent's most recent version is returned. The endpoint being called is Get Agent (Amazon Bedrock), part of the beta Claude API.